**How to read a long contract PDF with the Small Business plugin's contract-review skill**

Truncated PDFs are one of four edge cases in the gotchas reference of the contract-review skill, part of Anthropic's Small Business plugin in the anthropics/knowledge-work-plugins repository. The other three are flagging standard boilerplate, overlooking missing clauses, and disregarding whether a contract is a counterparty template or a negotiated draft. Each is presented as a Good/Bad pair.

The concern is where risky terms sit. Once a contract runs past 20–30 pages, the gotchas file says, the most dangerous terms are often in exhibits, schedules or "Order Forms" at the back. Its Bad example reads only pages 1–10 of a 40-page MSA (master services agreement). Schedules A–D begin on page 28 and hold the IP assignment and the liability cap, so the partial read yields a "clean" summary that never saw them.

The skill has Claude proceed as follows:

1. Read the whole document, every time.
2. Split a large PDF into chunks with the `pages` parameter. For the 40-page agreement, the example chunks are pages 1–10, 11–20 and 21–40.
3. Watch the section headings. Any heading that mentions "Schedule," "Exhibit," or "Appendix" is flagged explicitly, and Claude makes sure it was read.
4. Analyze every chunk first, and produce the summary only afterward.

The failure these steps prevent is a silent one. A PDF read only as far as page 15 drops key terms, and the missed terms go unreported.